Henrik runs developer tooling at a publishing house. His infrastructure group has set up an LLM gateway, a service that sits between applications and the model provider, and has handed him its address. He needs Claude Code on the developers' laptops to send its requests to that address, and he has been searching the list of models for a place to type it.

The destination has its own control. In Claude Code, the `ANTHROPIC_BASE_URL` environment variable changes where requests are sent, so that is the variable Henrik sets to the address he was given.

Choosing a model is done with the `model` setting, which takes either a model alias such as `opus` or a model name. Inside a session, developers can run `/status` to see which model they're on and `/model` to change it.